**`command` plugin source: how the version is computed**

A `command` source in a Claude Code marketplace entry obtains the plugin by running a command, and it has its own versioning rule. Claude Code always derives the version from what the command produced. The form is a 12-character hash on its own, or `<manifest version>-<hash>` when the plugin's manifest sets a version. The `version` field in the marketplace entry is ignored for `command` sources.